A math-homework helper has a "try harder" button. Ordinary questions work, but pressing the button produces a 400 error. The app runs on Claude Opus 5, sends `thinking: {"type": "disabled"}` on all requests, and the button raises effort, the `output_config.effort` setting for how many tokens the model spends.

Claude Opus 5 refuses disabled thinking in two situations: when effort is `xhigh` or `max`, and when effort is changed with a per-message `output_config` partway through a conversation. The button fails if it does either one.

The error disappears when the request omits the `thinking` field (`Thinking` in the C# and Go SDKs) or asks for adaptive thinking, as in this Messages API body:

```json
{
  "model": "claude-opus-5",
  "max_tokens": 64000,
  "messages": [{"role": "user", "content": "Check this proof again: ..."}],
  "thinking": {"type": "adaptive"},
  "output_config": {"effort": "xhigh"}
}
```